The `rescheduling` session status never appears on a self-hosted Claude Managed Agents server, so filtering sessions on it returns nothing. Sessions stay `running` during retries. To detect a retry, watch for `session.error` events whose `retry_status` has the type `retrying`. The field is spelled `retryStatus` in the Java and PHP SDKs and `RetryStatus` in the C# and Go SDKs.